A financial analyst opens Claude Code on Monday and her connected tools are gone. At startup she saw:

```text
Claude configuration file at /home/user/.claude.json was empty and no backup holds anything: starting with defaults.
```

The file named in the message was blank, and none of its `.backup` copies holds anything, so Claude Code started with defaults for what that file holds. She sets up again what she had configured there. For example, she re-adds her `user` and `local` scope MCP servers by running `claude mcp add` from her terminal, and she signs in again if Claude Code asks. Her `settings.json` files and `.mcp.json` are separate files. Before v2.1.318, Claude Code reported this situation as a corrupted file.